A program manager at an energy company has approval to roll out autonomous AI agents and must turn the security team's principles into a project plan. He needs a sequence of work that he can assign and track.

Anthropic's guide "Zero Trust for AI agents" includes an implementation workflow with eight phases. The workflow covers identity, access scoping, sandboxing, input and output controls, and memory safeguards. These are the areas that the eight phases span, and they should not be read as the names of the individual phases. Several of them line up with what Anthropic says Zero Trust (trust nothing, verify everything, assume breach has already occurred) requires for agentic systems: cryptographically rooted identities, permissions scoped per task, and memory protected against poisoning. The manager can check his plan against each covered area.